**What exactly is Alma in the Claude marketplace?**

Alma is an AI nutrition coach listed in the Claude marketplace. According to its listing, it does three things: it tracks what you eat, monitors 25+ micronutrients per meal, and scores your diet quality in real time. The scoring uses Harvard's Alternate Healthy Eating Index. The listing sums up the connection to Claude with the line "Your nutrition data, inside every Claude conversation," and it offers an "Add to Claude" option for connecting the two. These descriptions of Alma's tracking and scoring are the listing's own claims.